If a request to add a credential to a Claude Tag Bundle has valid hosts and a valid secret but one field that the API refuses, nothing at all is stored. A label containing `sk-ant-` breaks the rules, and so does one that is blank or runs over more than one line. That label is the required string `display_name`, which must be sent together with the equally required `allowed_hosts` and `auth`. The behavior belongs to the Claude Tag API (beta, available only to Claude Enterprise organizations).